**Q: Where does `claude plugin eval` look for cases, and how do I get machine-readable results without publishing the report?**

For Claude Code's `claude plugin eval` (v2.1.269 or later), the cases live in a directory below the plugin. By default that is the directory named by `experimental.evals` in the plugin's manifest, or `evals` when the manifest doesn't set it. Override it with `--eval-dir <dir>`.

`--json [path]` gives you the result document. With no path it prints to stdout, and with a `.json` path it writes to that file. `--no-publish` keeps the HTML report local.

```bash
claude plugin eval formatter --eval-dir my-evals --json results.json --no-publish
```

Write the target before `--json`, or it can be read as the output path.